**Ignored instructions and wasted steps in a skill run**

An agent using an Agent Skill sometimes skips a direction the skill gave it, or sinks time into work that achieves nothing. Either behavior can trace back to how the skill is written. A skipped direction suggests its wording might be ambiguous, and unproductive effort suggests the related instructions could be cut down or deleted. Both behaviors become visible in the complete log of the agent's actions during an eval run, which is known as the execution transcript.